Sonnet's 5 line has three separate Claude API model IDs: `claude-sonnet-5` for Claude Sonnet 5, `claude-sonnet-5-5` for Claude Sonnet 5.5, and `claude-sonnet-5-6` for Claude Sonnet 5.6. The last one covers more than its version number. It also matches "balanced" and any attribute phrasing about Sonnet, for example "latest sonnet," "newest sonnet" or "cheapest sonnet."